**Read-only Bash commands in Agent SDK apps and Claude Code GitHub Actions (breaking change)**

Agent SDK apps and Claude Code GitHub Actions were affected by a breaking change in Claude Code 2.1.347, released December 14, 2026. Read-only Bash commands that contain shell syntax, such as `$` or brackets, began to require approval. Either the app grants its permission, or a `Bash` allow rule covers the command.